The finance lead at a video game studio, Marcus, multiplies the number of seats on the studio's Claude Team plan by the seat price and gets a figure lower than the bill. Nobody was added and no seats were upgraded, though the developers worked heavily with Claude during the run-up to a release.

One thing to check is usage credits. On a Claude Team plan, if usage credits are enabled, the organization's bill may include charges for usage beyond seat limits. Those charges come in addition to what the seats themselves cost, so a simple seats-times-price calculation can fall short in a busy period. Marcus should find out whether usage credits are enabled for his organization and, if they are, allow for a usage-based amount in his forecasts. The Claude Help Center article "Manage usage credits for Team and seat-based Enterprise plans" explains how these credits work and how they are billed.